Ngrok Agent Skills is a plugin listed in the Claude marketplace at claude.com/marketplace/plugins/ngrok-agent-skills. The listing page has an "Add to Claude" button for adding the plugin to Claude. According to the listing, the plugin's purpose is to "Expose local services, route and secure traffic, receive webhooks, and more." It is made up of skills for working with ngrok, among them expose-localhost and receive-webhooks.